**Q: Which host does the MakeBox for GoHighLevel plugin's connector point at?**

It connects to `mcp.makebox.ai`. The MakeBox for GoHighLevel plugin, listed in the Claude marketplace, includes one connector, called Makebox Ghl, and its listing gives that address as the place it connects to. The plugin as a whole links the GoHighLevel CRM to Claude through MakeBox MCP (Model Context Protocol), covering contacts, conversations, SMS, appointments, pipelines and supported workflows. The connector's name is easy to confuse with the similarly spelled `makebox-ghl` skill in the same plugin. Makebox Ghl is the connector to `mcp.makebox.ai`, while `makebox-ghl` is the skill for setting up and using the MakeBox GoHighLevel MCP connection.